**Q: Am I right that the sample size numbers written into the protocol in Step 4 of the clinical-trial-protocol skill are supposed to come straight from the calculation output?**

Yes. One of the quality checks in Step 4 of Anthropic's clinical-trial-protocol skill, in the anthropics/life-sciences repository, requires the protocol's sample size section to use the actual values from the calculation JSON file. Step 4 saves those results as `waypoints/02_sample_size_calculation.json`. Another check requires that the sample size calculation completed successfully, or that the fallback was used with a disclaimer. That fallback applies when the calculation fails: it takes the enrollment target from similar trials found in Phase 1 and warns that a biostatistician must review and validate the sample size.